Waiting for asynchronously processed Claude API requests means asking for the batch's state again and again, with a pause such as `time.sleep(60)` in between, and stopping when the status reads `"ended"`. With the Anthropic Python SDK, each check against the Message Batches API is a call to `client.messages.batches.retrieve`, given the batch's `id`.

```python
import time
import anthropic

client = anthropic.Anthropic()

def wait_for_batch(batch_id):
    batch = client.messages.batches.retrieve(batch_id)
    while batch.processing_status != "ended":
        time.sleep(60)
        batch = client.messages.batches.retrieve(batch_id)
    return batch
```